**Organization webhooks in the Anthropic Terraform provider**

The Anthropic Terraform provider manages an Anthropic organization and its Claude Managed Agents resources as code. It is in public beta, so breaking changes may require updates to a configuration, and its only official source address is `anthropics/anthropic`.

One of its data sources, `anthropic_beta_organization_webhook`, represents a webhook endpoint. Such an endpoint is an HTTPS URL that receives a signed request for each event it subscribes to. This one is owned at the organization level: it belongs to the organization itself rather than to one of the organization's workspaces.

Using the data source takes an organization-level credential. The API answers with a 404 in either of two situations. In the first, Anthropic has not enabled the feature for the organization. In the second, the `org:admin` token is tied to a workspace other than the default one.

A single argument is required: `webhook_endpoint_id`, a String holding the ID of the webhook endpoint. The data source then exposes nine read-only attributes:

- `created_at`
- `description`
- `disabled_reason`
- `enabled_events`
- `id`
- `name`
- `state`
- `updated_at`
- `url`

Two of these are timestamps in RFC 3339 format: `created_at` records when the endpoint was created, and `updated_at` records when it was last changed. Two others are text about the endpoint. `name` is a short label and `description` holds notes, and each is an empty string when none was given.